# Questions and Answers on the Arguments of `/telegram:configure`

`/telegram:configure` is a Claude Code skill in the Telegram plugin of Anthropic's claude-plugins-official repository.

**How many ways can it be called?**
There are three, and the argument selects the branch:

```
/telegram:configure
/telegram:configure <token>
/telegram:configure clear
```

The first shows status and guidance, the second saves the bot token, and the third removes it.

**What should `<token>` look like?**
The skill expects the format that BotFather, Telegram's bot-creation account, issues: a numeric prefix, then a colon, then a long string, as in `123456789:AAH...`.

**What exactly does `clear` delete?**
It removes the `TELEGRAM_BOT_TOKEN=` line from the plugin's `.env` file. If that is the file's only line, the file itself is deleted.

**Does the status report reveal the token?**
Not in full. The skill instructs Claude to state whether the token is set and, if so, to show just the first 10 characters in masked form, like `123456789:...`.

**What else does the status report cover?**
Claude is told to give the direct-message (DM) policy with a one-line meaning, the allowed senders, and any pending pairings (pairing requests awaiting approval) with their codes. It closes on a concrete next step that fits the state. With no token saved, for instance, the step is to run `/telegram:configure <token>` with the token from BotFather. With a token set and someone allowed, the message is "Ready. DM your bot to reach the assistant."

**Which tools does the skill declare?**
Its allowed tools are Read, Write and four Bash patterns: `ls *`, `mkdir *`, `echo *` and `chmod *`.